**`$`, `e`, and `next` in a Claude Code mod hook**

`$`, `e`, and `next` are the three arguments that Claude Code passes to a mod's hook, which is a function registered for a named event. `$` is the mods API, `e` is the event, and `next` is the next handler for that event. They arrive in that order. The JavaScript hook below uses all three: it logs through `$`, reads the tool name from `e`, and passes the event on with `next`.

```javascript
on('tool.call', async ($, e, next) => {
  $.ui.log('Claude is about to use ' + e.tool)
  return next(e)
})
```